SSH sessions that wouldn't start or couldn't be reached after a computer updated to Claude Desktop v18.19841.1 could point to a missing Claude Code version on the host. That release, dated 2026-12-01, set the requirement for SSH hosts at Claude Code 2.1.334. Organizations that manage the installation on their hosts, or that run their own mirror, were told to make 2.1.334 available ahead of the computers' update.